**Q: I keep my old decks in Plus AI already. Can Claude get at them through the Plus AI MCP plugin, and will I be able to see the slides wherever I'm using Claude?**

Claude can reach those decks, but the preview has a condition. Plus AI MCP, the plugin on the Claude marketplace for creating and editing PowerPoint presentations, can find and use existing PowerPoint files in your Plus AI workspace once your Plus AI account is connected. Slide previews are available only in compatible Claude interfaces, so you should not count on seeing them everywhere you use Claude. Separately from previews, the plugin can export editable PowerPoint files and PDF files.